Limiting a plugin agent to particular tools is done with an array in its YAML frontmatter:

```markdown
tools: ["Read", "Grep", "Glob"]
```

That `tools` field is the only optional one. The agent must also declare a `name`, a `model`, a `color`, and a `description` that states its triggering conditions using `<example>` blocks. The whole definition is a Markdown file at `agents/agent-name.md`, the format given in Anthropic's create-cowork-plugin component schemas in the anthropics/knowledge-work-plugins repository.